Teachers at a school have ordinary Mac accounts without admin rights, so the technician used to walk from room to room typing his password for each Claude update. The school runs Claude Desktop as a third-party (3P) deployment.

Installing from a newer package ends the rounds. Claude Desktop v7.37095.0 (2026-11-24) changed macOS updates in third-party deployments to install with no administrator prompt for standard users. This holds where Claude was installed from the PKG of that release or a later one, so the technician installs from such a PKG on each Mac.

If he wants versions to hold still during exam weeks, he sets `disableAutoUpdates`, which stops updates. Where a configuration server is in use, that server must send the key too.